**In my tests the model declined to store sensitive text. Can I treat that as guaranteed?**

*Using `claude-sonnet-5-5` with the memory tool, and it refused each time I tried.*

Your tests match the normal behavior, but it isn't a guarantee. With the memory tool, Claude models, `claude-sonnet-5-5` included, usually refuse to write sensitive information to memory files, and "usually" leaves room for exceptions.

A stronger guarantee comes from your own code. The memory tool is client-side: Claude requests an operation such as `create`, `str_replace` or `insert`, and your handler performs the write. Add a validation step that strips sensitive data from the content before the handler writes the file. That check then applies whether or not the model refused.